# Decision guide: what to change after a surprising Claude Code plugin eval

`claude plugin eval` runs a plugin against test cases and scores them with graders, the pass/fail checks attached to each case. An unexpected result may call for an edit to the case, an edit to plugin code, or no edit at all.

**Edit the case when the task outgrows the defaults.** A run gets 10 turns and 300 seconds unless the case says otherwise. If runs stop at the turn cap, raise `max_turns`. If they time out, raise `timeout_seconds`.

**Edit the case when agent mocks run short of calls.** Mocks replace the plugin's real MCP servers by default, and those of `type: agent` share one budget per run, no matter how many there are. Its size is `max_turns` multiplied by four, so the default 10 turns allow 40 calls. Answers taken from `.replay/` recordings use up the budget like any other call. Compare the number on the case's `mock budget` progress line with the calls your skill makes, and raise `max_turns` if it falls short.

**Edit the mod when a permission hook overrides the run.** A message saying that a plugin's permission hook "approved calls" or "tried to allow calls" points to a mod. The run's own permission check didn't allow certain tool calls, and the mod answered `allow` for them anyway. The correction belongs in the mod's `tool.check` handler, followed by another run of the suite.

**Change nothing when an unscored grader fails.** In a two-arm run, where the case executes both with the plugin and as a no-plugin baseline, a grader may show `passed: false` beneath a run that scored 1.0. Its `scored` field is `false`, which marks a deliberate exclusion from the score.